To decide well among several choices, a user needs to know what each one means and what its main benefits or trade-offs are. One or two sentences per choice is the recommended space for that explanation. In Claude Code slash commands, the text goes in the `description` of each option passed to the AskUserQuestion tool, and the recommendation is made by the command-development skill's interactive-commands reference, part of the plugin-dev plugin in anthropics/claude-plugins-official.